A training lead has a written description of the new-hire process and a photo of a whiteboard sketch. She wants a clean visual that shows the steps in order, and perhaps a schedule view as well.

She can do this with the Figma interactive connector in Claude, part of Anthropic's January 26, 2026 launch of interactive connectors, which show work tools inside the conversation by way of MCP Apps. The Figma connector lets users prompt to turn text and images into flow charts, Gantt charts or other visual diagrams in FigJam. Her process description and sketch can become a flow chart, and the schedule can become a Gantt chart, without her switching tabs. Apps are connected at claude.ai/directory under the "featured" section.